An access-overview page at an insurance company relies on a hand-edited spreadsheet of the roles defined in each Claude Enterprise organization. It goes stale whenever someone adds or renames one.

The Compliance API can replace the spreadsheet. List Compliance Roles returns a paginated list of the roles defined on one organization:

```bash
curl --fail-with-body -sS \
  "https://api.anthropic.com/v1/compliance/organizations/91012d09-e48b-438e-a489-1bebfd8fa6f9/roles" \
  -H "x-api-key: $ANTHROPIC_COMPLIANCE_ACCESS_KEY" \
  -H "anthropic-version: 2026-10-21"
```

Records include an `id` such as `rbac_role_01N2pQrS8tUvWxYz5AbCdEfGh`, along with `name`, `description`, `created_at` and `updated_at`. For a detail view, Get Compliance Role fetches a single role by ID.

Both endpoints need a Compliance Access Key with the `read:compliance_org_data` scope. The list takes the same `limit` and `page` parameters as the organization users endpoint, so when `has_more` is `true`, the developer sends `next_page` back unchanged as `page`.